The Compliance API is a security feature included in the Claude Enterprise plan. It provides programmatic access to Claude usage data, including activity logs, chat histories, and file content. Results can be filtered by user and by time range. It is one of the capabilities that Enterprise offers in addition to everything in the Team plan.